**Comparing call-review, pipeline-review and customer-evidence in the Endgame Plugin for Claude**

Alongside a connector to app.endgame.io, the Endgame plugin for Claude ships seven skills. Three of them examine or assess material: call-review, pipeline-review and customer-evidence. The remaining four are account-brief, meeting-follow-up, meeting-prep and stakeholder-map. The table sets out the three as the Claude marketplace listing describes them. GTM stands for go-to-market, and CRM for customer relationship management.

| Skill | What it does | Requests it is meant for |
|---|---|---|
| call-review | Reviews customer, prospect, partner, renewal, implementation, support or sales calls | Call review |
| pipeline-review | Reviews active GTM pipeline | Pipeline review, forecast inspection, deal risk, slip risk |
| customer-evidence | Finds, evaluates and packages source-backed customer evidence for GTM work | Customer proof, examples, quotes, references, case-study material, win evidence, product feedback |

Calls are the subject of call-review, and its description names the inputs it uses: transcripts, recordings, summaries, CRM and account context.

For pipeline-review, the description names scopes instead. The skill looks at active pipeline, and it can do so for reps, managers, teams, segments, regions, accounts or time periods. A question about whether deals in a region might slip falls here.

The customer-evidence skill is described by three actions: finding evidence, evaluating it and packaging it. Someone looking for a customer quote, a reference or material for a case study is asking for this skill's output.